**Q: I administer a third-party (3P) deployment of Claude Desktop. Can I show our own name in the app, and can I choose where artifact previews are rendered?**

Claude Desktop v1.24012.0 (2026-07-21) added keys for both on 3P deployments:

- `deploymentDisplayName` customizes the deployment name shown in the account menu and sidebar.
- `deploymentDisplaySubtitle` adds an optional subtitle in the same places.
- `userContentRendererUrl` sets the HTTPS origin that renders artifact and file previews. Left unset, it uses the default Anthropic-hosted renderer.

Note a later breaking change: v1.25927.0 (2026-08-04) altered the nested v2 bootstrap response, placing the two display keys under `appearance` and `userContentRendererUrl` under `workspace`. The flat MDM key names did not change.